Redirect URIs, the addresses that the browser returns to after sign-in, should all be registered on a Sign in with Claude OAuth app (beta) before you publish it. The homepage's hostname should be final by then as well. The reason is that a live app treats additions more strictly. A new redirect URI must be on a proven domain, and it sends the app back to review, unless the domain rules exempt it. Later changes can also limit sign-in.